**I'm new to MCP Apps. What host does Claude actually serve my app's UI from, and why does it look different in each chat?**

Each rendered instance of your UI, called a view, loads from your connector's own sandbox host, a subdomain of `claudemcpcontent.com`. If you haven't set `ui.domain` on the view's `ui://` resource, every conversation gets a different host, which is what you're seeing.

Once you set `ui.domain` on your server, conversations can share one host. Don't depend on that in every conversation, though. The host matters if you embed your own website in the view and that site restricts framing, because its `frame-ancestors` directive has to list the exact sandbox host along with `https://claude.ai`.